A unit-conversion tool on a surveying firm's MCP server rewrote a reference file of benchmark elevations from meters into feet. The developer waits for the original to return, since the file comes from a protected collection. Several syncs later, it is still in feet.

The collection is a memory store attached with `access: "read_only"` in a Claude Managed Agents self-hosted sandbox (beta). A file altered there by `bash`, or by a custom tool or MCP server served from the sandbox, stays altered, and routine syncs do not repair it. The change never reaches the store. Only two events clear it. One is a new version of that memory in the store, which the worker's next sync writes over the file. The other is the worker finishing with the session and removing the directory. Until one of them occurs, the agent reads feet.